**When I drop a CSV into the assistant-ui spreadsheet analyst, my understanding is that it lands in the sandbox as a file instead of being pasted into the message. Is that so?**

That is how it works. In the assistant-ui × Claude Managed Agents quickstart, dropping a CSV on the composer runs the attachment adapter in `attachments.ts`. The adapter awaits `initialize()` so that a session exists, uploads the file to the Files API, and mounts it read-only into the sandbox with `sessions.resources.add`. The file lands under `/mnt/session/uploads/`. All of this finishes before the message is sent, and the message itself just tells the analyst where the file is. On the thread, the mounted file shows as a chip.